Visitors to a botanical garden ask a talking kiosk about plants, and the developer wants it to fill pauses by reading the agent's reasoning aloud. The speech engine receives nothing to say during those pauses.

The kiosk runs on Claude Managed Agents, where the `agent.thinking` event is only a progress signal. It tells the client that the agent is thinking, and it carries no thinking content, so it cannot be used to display or speak the reasoning. The agent's text output arrives in `agent.message` events, and those are what the speech engine should read.

A workable design plays a short chime or a fixed phrase such as "One moment" on `agent.thinking`, then speaks the answer from `agent.message`. By default, `agent.message` is buffered and is emitted only after the model request that produced it finishes.